**Q: I thought `mcpdo events/poll` would keep polling in a loop, but it exits, and I never see older events. What's going on?**

`events/poll <name> [key:=value…]` in `mcpdo`, the experimental MCP Inspector connection client, performs exactly one poll. It prints the occurrences and a `cursor`, a position you pass back with `--cursor` on the next run. When you omit `--cursor`, the poll starts from now.

```bash
mcpdo @my-server events/poll deploy.completed region:=us-west1 --cursor cur_3
```

The event name and arguments can also be given as `--event-name` and `--event-arg`. For continuous delivery, `events/stream` opens a push subscription instead. Both commands need the Events extension (2026-07-28 protocol and later): a modern connection to a server that advertises it, or they fail with `events_unsupported`.